**Why didn't my deletion from the store stick?**

Check whether a running session had touched the same memory. If an agent in a self-hosted sandbox modified its local file after the worker's previous sync, and the memory was deleted from the store in that same window, the worker sees a deletion on one side and a change on the other. It responds at the next sync by creating the memory anew from the modified file. Claude Managed Agents (beta) applies this conflict rule, "deleted in the store, changed in the sandbox", to stores attached with `access: "read_write"`.